**An auth failure cleared my `/goal` once, but my colleague in the desktop app says hers survived one. Who's right?**

Both of you can be, because the outcome depends on who manages the credentials. When Claude Code handles its own credentials, an authentication failure is an error you have to fix, so it clears the active goal (the completion condition Claude was pursuing) and prints a warning that starts with `Goal cleared after an unrecoverable error`. Resolve the failure, then run `/goal <condition>` to set the goal again.

When a host manages credentials for you, as the desktop app or a cloud session does, Claude Code leaves the goal active. The host restores access on its own in that setup.